# Two engineers discuss look-alike dashboards from Claude Sonnet 5

**Priya:** Our prototype tool sends open-ended dashboard briefs to Claude Sonnet 5, and the results keep sharing one look.

**Marco:** That can happen. On open-ended frontend and design briefs, Claude Sonnet 5 might settle into a consistent default style. It reads well for some briefs, but it can be a poor fit for dashboards, dev tools, fintech, healthcare, or enterprise apps.

**Priya:** I added "don't use that color" and "make it clean and minimal." The palette changed, and then every run used the new one.

**Marco:** Generic instructions tend to do that. They move Claude Sonnet 5 to another fixed palette without producing variety.

**Priya:** Then I'll raise `temperature`.

**Marco:** The Claude API will reject the request. Setting `temperature` on Claude Sonnet 5 returns a 400 error, and so does setting `top_p` or `top_k`. The constraint is new for Sonnet-class models, so take those parameters out of anything we migrate and steer variety with system-prompt instructions.

**Priya:** What instruction gives different designs from run to run?

**Marco:** Ask for options ahead of the build. Since `temperature` is not accepted on Claude Sonnet 5, that is the recommended route to meaningfully different design directions across runs. Here is the prompt:

```text
Before building, propose 4 distinct visual directions tailored to this brief (each as: bg hex / accent hex / typeface, plus a one-line rationale). Ask the user to pick one, then implement only that direction.
```

**Priya:** So it breaks the default style, and our users get to choose.

**Marco:** Yes, and only the chosen direction gets implemented.